California stands apart from most states on both breaks and expenses, according to one of Anthropic's legal skills for Claude. Penalty pay makes it the outlier on meal and rest breaks, an area where most states are said to have minimal rules, and it requires expense reimbursement where most states do not. The skill making these claims is `policy-drafting`, in the employment-legal plugin of the anthropics/claude-for-legal repository, which lists both topics as common sources of jurisdictional variance.